`listing-compliance` is a skill in the Amazon Selling Partner plugin, which connects a Seller Central account to Claude and is currently in beta. The plugin's Claude marketplace page calls it a "Pre-flight compliance gate before any listing write." The skill identifies which Amazon listing and regulatory requirements apply, with FDA, EPA, CPSC, FCC, FTC, disclosures, GTIN and category gating named among them.